Mei has just taken over as Primary Owner of her company's Claude organization. Before touching any settings, she wants to know whether staff can already hand each other the plugins they build.

The starting state depends on the kind of organization and the kind of sharing. Sharing with specific people is on by default for Team plans, and also for Enterprise organizations that haven't changed the setting. HIPAA-ready organizations are the exception: there it is off by default. Sharing with groups, which exists on Enterprise plans, is off by default.

To see or change these, Mei opens Organization settings > Plugins & skills and the "Policy" tab. The Skill sharing toggle governs person-to-person sharing, and the Share with groups toggle governs groups. Plugin sharing uses these same toggles as skill sharing.